**My manager wants one number for what we'd save by lowering effort or switching models on the Claude API. What do I give her?**

Give her a range. The way to size this lever is to take the tradeoff curves that Anthropic publishes on its Cost Optimization page and apply them to the places where your spend is most concentrated. The result is a savings ceiling, and it stays a range for a specific reason: effort and model changes exchange cost for intelligence, and the quality cost on your workload is unknown until you run an eval.

A single figure would imply you already know how far you can go before quality drops. You can report a measured number once the eval has tested the change.